A chemistry supplier's product Q&A service keeps its model IDs in a config file. Before adding handling for declined requests, the maintainer wants a startup check that each configured model is covered.

The relevant Claude Platform feature is refusals and fallback. A refusal is a response with `stop_reason` set to `refusal`, returned when a safety classifier declines a request, and fallback sends that request to another model. Twelve models are supported:

- `claude-fable-5-2`, `claude-fable-5-1`, `claude-fable-5`
- `claude-mythos-5-2`, `claude-mythos-5-1`, `claude-mythos-5`
- `claude-opus-5-6`, `claude-opus-5-5`, `claude-opus-5`
- `claude-sonnet-5-6`, `claude-sonnet-5-5`
- `claude-haiku-5-5`

The startup check can compare each config entry with these IDs. Choosing a fallback target is a separate question: server-side fallback, where the API retries inside one request, is in beta and lets you name only permitted models.